Augment Code, a company that builds AI-powered software development tools, tested multiple AI models and then selected Claude on Google Cloud. Anthropic's case study on Augment gives three main reasons for the choice. The first was Claude's code understanding capabilities, the second was security, and the third was infrastructure reliability.